**I run a sales team and mostly want the big picture. If Claude builds us a competitive intelligence dashboard, what would I see on the front page?**

The dashboard Claude creates can open with an overview page that has three parts. Competitor cards give each rival's win rate, trend direction, average deal size and sales cycle at a glance. A pattern detection area highlights key patterns Claude found, with frequency data. Comparative metrics put your win rate against each competitor side by side.

In one example dashboard built from CRM data and competitive research, that comparison read 72% vs DataGuard, 81% vs BackupPro and 68% vs SecureVault, and one highlighted pattern was "Security hooks early, decisions turn on 'more customers' + 'too simple'".